**Finding the sites that Claude Code's sandbox blocked in a `claude -p` run**

When the Claude Code sandbox blocks a site during a run of `claude -p`, a user may want to see which site it was. The release of January 6, 2027, version 2.1.361, made that information available by having `claude -p` report the blocked sites. The place where they appear is `permission_denials`.